**Q: When a new Claude API version comes out, will my Go service start using it on its own? I haven't touched the Anthropic Go SDK dependency in a while and I'm nervous.**

It won't switch by itself. Each request to the Claude API uses an API version, and the Go SDK ties that version to its own major version: your requests use whichever API version was current when that major version was released. A service that stays on one major version therefore keeps the same API version, including across minor updates. Moving forward is a deliberate step, done by upgrading the SDK to a new major version. As an example, version 2.0.0 is the first Go SDK release to use API version `2026-10-21`.